Fatima, a cloud administrator for a furniture retailer, holds an AWS access key, a secret key and a session token. She is about to retire a vault credential on Claude Platform on AWS and is unsure how to present those three values in curl.

The AWS example for the beta Archive a Credential endpoint authenticates with AWS SigV4 request signing. Three curl options carry it: `--aws-sigv4` names the region and `aws-external-anthropic`, `--user` holds the access key and secret key joined by a colon, and the `x-amz-security-token` header holds the session token.

```bash
curl https://aws-external-anthropic.$AWS_REGION.api.aws/v1/vaults/$VAULT_ID/credentials/$CREDENTIAL_ID/archive \
    -X POST \
    -H 'anthropic-version: 2026-10-21' \
    -H 'anthropic-beta: managed-agents-2026-04-01' \
    --aws-sigv4 "aws:amz:$AWS_REGION:aws-external-anthropic" \
    --user "$AWS_ACCESS_KEY_ID:$AWS_SECRET_ACCESS_KEY" \
    -H "x-amz-security-token: $AWS_SESSION_TOKEN" \
    -H "anthropic-workspace-id: $ANTHROPIC_AWS_WORKSPACE_ID"
```

Unlike the `api.anthropic.com` example, this one has no `Authorization: Bearer` line.